# How to tell MCP clients where your authorization server is

These steps are for authors of Model Context Protocol (MCP) servers who target specification version 2026-07-28.

**1. Prepare a Protected Resource Metadata document.** An MCP server must implement OAuth 2.0 Protected Resource Metadata (RFC 9728), the standard through which it states where its authorization servers are located. Include the `authorization_servers` field and list one authorization server or more. A document that omits the field or leaves it empty does not conform.

**2. Pick a discovery mechanism.** Your server must implement one of these two:

- *Header.* When you return `401 Unauthorized`, put the URL of the metadata document in the `WWW-Authenticate` HTTP header under `resource_metadata`, as RFC 9728 Section 5.1 describes.
- *Well-known URI.* Serve the document at a well-known URI as RFC 9728 specifies.

**3. If you chose the well-known URI, decide where it lives.** For an MCP endpoint at `https://example.com/public/mcp`, two locations are allowed:

```text
At the path of the MCP endpoint:
https://example.com/.well-known/oauth-protected-resource/public/mcp

At the root:
https://example.com/.well-known/oauth-protected-resource
```

In the first form, the endpoint's path (`/public/mcp`) comes after `/.well-known/oauth-protected-resource`.

**4. Consider stating the required scopes.** The `WWW-Authenticate` challenge can also carry a `scope` parameter, which tells the client which scopes are required for accessing the resource. The specification permits this parameter and does not list it among the two required discovery mechanisms, so `scope` alone does not satisfy step 2.